Every quarter, the CTO of a company that makes crop-monitoring software for vineyards gets asked how much the engineers actually use their AI coding tool. Her answer so far comes from screenshots pasted into a slide. She wants the numbers pulled by a script and drawn on the company's own charts.

The Claude Code Analytics Admin API does this. It gives programmatic access to daily aggregated usage and productivity metrics for an organization's Claude Code users, so a team can analyze developer productivity and build custom dashboards. The endpoint is `/v1/organizations/usage_report/claude_code`:

```bash
curl "https://api.anthropic.com/v1/organizations/usage_report/claude_code?\
starting_at=2025-09-08" \
  -H "anthropic-version: 2026-10-21" \
  -H "x-api-key: $ANTHROPIC_ADMIN_KEY"
```

Because the endpoint belongs to the Admin API, it needs Admin API credentials; here `$ANTHROPIC_ADMIN_KEY` holds a Console Admin API key. It is available on the Claude API.